**Avoiding repeated corrections**

To spare a business owner from fixing the same thing twice, every change they make to drafted outreach gets written back into their voice profile, the stored description of their writing habits that later runs inherit. This depends on Claude asking what should change once the sequence has been shown, treating that initial version as something offered for revision rather than finished work. The instruction sits in the approval step of the outreach-composer skill in Anthropic's small-business plugin.